**Where do the session event types live in the Rust SDK for Managed Agents?**

*I can create a session, but I can't find what to import for streaming and sending events.*

Managed Agents is a beta feature of Claude Platform, so the Rust SDK puts it under `client.beta()`. The handle for a session's events is `client.beta().sessions().events()`, and the matching types are in `anthropic::types::beta::sessions::events`. `BetaManagedAgentsStreamSessionEvents` is what you receive from the stream, while `BetaManagedAgentsEventParams` is what you send. `BetaManagedAgentsAgentEvaluatedPermission` describes a tool call's permission, `BetaManagedAgentsUserToolConfirmationResult` holds your allow or deny decision, and `EventSendParams` wraps a send request. Short aliases keep the code readable:

```rust
use anthropic::types::beta::sessions::events::{
    BetaManagedAgentsAgentEvaluatedPermission as Permission,
    BetaManagedAgentsEventParams as UserEvent,
    BetaManagedAgentsStreamSessionEvents as Event,
    BetaManagedAgentsUserToolConfirmationResult as Decision, EventSendParams,
};

let events = client.beta().sessions().events();
```